**Q: We've been through one painful migration already. How does Anthropic's Code Modernization Playbook suggest using Claude Code so we don't land in the same spot again?**

The playbook lays out a sequence. Teams can use Claude Code, an agentic coding tool, to extract institutional knowledge from the legacy codebase, then create understandable documentation, and then facilitate migration and Q&A through robust test suites. Anthropic's Code Modernization Playbook says this process prevents the cycle from repeating. The result it describes is that codebases, along with the critical systems that run on them, can easily migrate to more modern architectures. It treats the whole process as knowledge preservation, one of the returns of modernization.